Over half of families affected by genetic disorders were left without a clear answer about the DNA change behind the condition. Lacking that answer lowers their chances of accessing family counselling and of understanding their child's future, and it lowers much further their chances of accessing clinical trials or targeted therapies. This assessment was given to Anthropic by Professor Daniel MacArthur of the Centre for Population Genomics, a joint initiative of the Garvan Institute and the Murdoch Children's Research Institute.